**Q: Does the quote-build skill in Claude for Manufacturing push the finished quote into our ERP? And who gets to see rates and margin?**

Nothing is written back to the ERP. The skill treats the quote as a document that the estimator files and sends. Rates are resolved according to the plugin's `shared/secret-config.md` file and are shown only where its audience rule allows. Margin has a fixed home: the margin line appears on the internal cost-basis sheet, the document that the estimator keeps and defends, and it never appears on the customer-facing quote.